**Where do my `@tool` functions go when I port from the Claude Agent SDK to Claude Managed Agents?**

Each one becomes a custom tool entry in the agent's `tools` list. Functions written with `@tool` in Python or `tool()` in TypeScript are described in Claude Managed Agents (beta, header `managed-agents-2026-04-01`) by four fields: `type` set to `"custom"`, a `name`, a `description`, and an `input_schema` written in JSON Schema. A weather tool in Python looks like this:

```python
agent = client.beta.agents.create(
    name="weather-agent",
    model="claude-opus-5-6",
    tools=[
        {
            "type": "custom",
            "name": "get_weather",
            "description": "Get the current weather for a city.",
            "input_schema": {
                "type": "object",
                "properties": {"city": {"type": "string"}},
                "required": ["city"],
            },
        }
    ],
)
```

That entry only declares the tool. Your client still holds the function and runs it when an `agent.custom_tool_use` event arrives.